# Walkthrough: Dividing Alert Work Between People and Claude at Panther

Panther is a cloud security monitoring platform whose AI agent is powered by Claude in Amazon Bedrock. This walkthrough arranges the capabilities described in Anthropic's case study by who does what.

1. **Logs are gathered.** Panther lets customers normalize and centralize their logs in a security data lake, a central store for security data.
2. **The team defines its signals.** Customers create trusted, tailored alerts with low latency. Founder Jack Naglieri holds that "Security teams are best served to create signals relevant to them."
3. **Claude judges risk first.** Naglieri casts Claude as the first line of defense in assessing overall risk level, and he considers this very scalable and high fidelity compared with always routing signals to a human. AI analysis identifies and prioritizes critical signals, and automated triage performs at junior/mid-level analyst capability.
4. **Agents do the supporting work.** CEO William Lowe said the agents write queries, summarize context and add compliance-ready comments as well as triaging alerts, all within the customer's own trusted environment. Interactive analysis and correlation of alerts belong here too.
5. **Detections improve.** Claude powers recommendations for security rule refinement, detection-as-code feedback loops, and novel pattern detection across enterprise data.

Lowe named the outcomes as faster response times, less manual toil and stronger security outcomes. The case study adds a lower mean time to resolution for incidents, a reduction in alert fatigue of up to 70% through automated triage, and triage and response times up to 60% faster.